**Decision guide: does the PagerDuty connector for Claude list what the job needs?**

Someone with a PagerDuty account who is considering the PagerDuty connector in the Claude marketplace can compare the planned work with its listing by asking three questions.

*Is the job one of the stated uses?* The listing says that the connector lets a user manage incidents, create services, schedule overrides and track on-call rotations, all with that user's PagerDuty account. A job that fits one of those four descriptions is one that the connector is advertised to handle.

*Does the job's area have a manage tool?* The connector's tools are named with either a `browse_` or a `manage_` prefix. Seven areas have one of each: incidents, services, schedules, teams, event orchestrations, alert grouping and status pages. For example, an engineer whose work concerns schedules finds both `browse_schedules` and `manage_schedules`, and one working with services finds both `browse_services` and `manage_services`.

*Is the area one of the four with a browse tool alone?* These tools are listed with no manage counterpart:

- `browse_escalation_policies`
- `browse_users`
- `browse_change_events`
- `browse_activity`

Take a team lead with two jobs in mind, one about incidents and one about escalation policies. Managing incidents is a stated use, and `manage_incidents` is listed next to `browse_incidents`. Escalation policies are not among the four stated uses, and the only tool named for them is `browse_escalation_policies`.